The volunteer who runs technology for a community orchestra has been asked to stream Saturday's concert. She has a camera feed and access to Bitmovin, but she has never set up the step that processes the video while the event is happening.

The Bitmovin plugin for Claude includes a skill for this job, `bitmovin-encoding-live`. It guides a user through creating and starting a Bitmovin live encoding. The options it covers are RTMP, redundant RTMP, SRT, or a custom-built template assembled from the user's free-text use case. If one of the first three matches her setup, she can ask for it by name. Otherwise she can describe the concert stream in her own words, and that description is what the custom template is built from. The guidance runs through both creating the encoding and starting it.